Test requests are how you verify a customer-linked Enterprise Frontier Safeguards (EFS) workspace on Claude Platform. Send them before any real traffic, through the linked workspace, carrying the customer's user profile ID. They confirm that the bucket attach took effect and that objects arrive. Your customer does the checking in their own bucket, and on Google Cloud Storage they look in the customer's own folders. Remind them that new objects can take a while to appear.